`/compact` is the command named in a save warning that Claude Code 2.1.332 (November 25, 2026) added to VS Code and Desktop's Code tab. The warning appears when part of a session couldn't be saved, and it says how to save the session with `/compact`. The release also added a notice in both places for a resumed session whose earlier messages weren't loaded, which the terminal already showed.